After connecting a local build and a hosted endpoint, Sakura Adeyemi finds one connection called `node` and another whose name is an entire URL. She wants short labels she can remember.

In `mcpdo`, the experimental MCP client shipped in `@modelcontextprotocol/inspector`, a connection made from a catalog entry takes that entry's name. An ad-hoc connection, made straight from a command or URL, takes its first token instead: `node`, `docker`, or the URL itself. To choose the name, she puts `@name` on the `connect` command:

```bash
mcpdo connect @api https://example.com/mcp
mcpdo @api tools/list
```

The label has to be given at connect time. With it, the hosted endpoint becomes `api`, and Sakura addresses it as `@api` on every later command.